Marta maintains a Windows check-in kiosk for a hospital's visitor desk, and the kiosk embeds Zoom meetings. All outbound traffic in the building passes through a corporate proxy, and she wants to know where proxy handling belongs in her startup code.

The Windows Meeting SDK authentication guide in the Zoom plugin, a partner-built plugin in Anthropic's knowledge-work-plugins repository, gives it a fixed position. An app that must work behind corporate proxies registers a network connection handler after `InitSDK` but before authentication. Marta's order is therefore `InitSDK`, then the handler registration and the wait for proxy detection, then `CreateAuthService` and `SDKAuth`.

The step is optional. According to the guide it is only needed behind a corporate proxy or when SSL certificate handling is required, and most apps can skip it. Marta's kiosk sits behind a proxy, so hers is one of the apps that needs it.